An admin who wants developers to have the company's plugin marketplace in Claude Code without each person adding it by hand can pre-register it. For a repository on a self-hosted GitHub Enterprise Server instance (Team and Enterprise plans), two choices matter. The URL is written in full, as `owner/repo` would point at github.com, and HTTPS is the safer scheme, because a machine that hasn't trusted the server's host key cannot clone over SSH. The entry goes in the `extraKnownMarketplaces` setting in managed settings.